**Q: Syncing team rosters into Claude Enterprise groups. Which calls do I need for reading the current roster, adding and dropping people?**

Three Admin API calls cover it, all on the `members` sub-resource beneath the group:

```
GET    /v1/organizations/rbac_groups/{rbac_group_id}/members
POST   /v1/organizations/rbac_groups/{rbac_group_id}/members
DELETE /v1/organizations/rbac_groups/{rbac_group_id}/members/{user_id}
```

`GET` returns who is in the group, `POST` adds a member, and `DELETE` removes the member named by the trailing `user_id`. A sync job can read the list, compare it with your roster, then issue the additions and removals.

Group reads need the `read:rbac_groups` scope on an Enterprise Admin API key, and group `POST` and `DELETE` calls need `write:rbac_groups`. These endpoints aren't offered to Claude Console organizations.